FDA-Clinical-Protocol-Template.md is an asset of the clinical-trial-protocol skill in Anthropic's GitHub repository anthropics/healthcare. It is a suggested protocol format for Phase 2 and 3 trials funded by the National Institutes of Health (NIH) and conducted under a Food and Drug Administration (FDA) Investigational New Drug (IND) or Investigational Device Exemption (IDE) application. Its Section 9.4, Statistical Analyses, includes the subsections 9.4.3 Analysis of the Secondary Endpoint(s), 9.4.4 Safety Analyses, 9.4.5 Baseline Descriptive Statistics and 9.4.6 Planned Interim Analyses.